# Worked example: one §8 declaration in the `/ip-legal:portfolio` skill

This example follows a US trademark, TM-US-001, through the portfolio skill of the ip-legal plugin in Anthropic's claude-for-legal repository.

**Entering the register.** The skill takes in new asset records from three places: prosecution skills (when an application is filed or a mark clears), clearance skills (when a mark is adopted and a filing is queued), and assignment recordals. Its deadlines are computed from the dates that it is given.

**Checking use.** Suppose the §8 declaration is approaching and the mark's use is uncertain. The skill states that a §8 requires use in commerce, so `/ip-legal:portfolio --audit` flags the mark, as it would one recorded as `use_in_commerce: false`. The mark needs a use audit before filing or an excusable nonuse declaration.

**Handing off.** A "file §8 now" trigger goes to the attorney with the deadline and what to bring. The skill files nothing; the attorney or foreign associate executes every action.

**Recording the filing.** A user runs `/ip-legal:portfolio --update` and says, "We filed the §8 for TM-US-001 on March 4, specimen attached." If that user's role is Non-lawyer, the skill's consequential-action gate requires an explicit yes first. Claude is then to set `status: filed`, record `filed_date`, and compute what comes next, which the skill gives as the §9 renewal 10 years out.

**Confirming acceptance.** The "filed" entry means only that someone told the skill so. It does not show that the USPTO accepted the declaration, because the skill does not read office records or verify deadlines against USPTO TSDR, WIPO or another registry. Acceptance has to be confirmed through TSDR or the IP management system.